`speed: "fast"` turns on fast mode, which gives faster output at premium pricing. On December 21, 2026, Anthropic launched fast mode for Claude Opus 5.6 on two Google Cloud offerings: Claude Models on Google Cloud (Anthropic managed) and Claude Models on Google Cloud (Google managed).

```json
{ "speed": "fast" }
```

On the Google managed offering, this setting goes on a Messages API request, and the prices are set by Google Cloud.